**Need a recurring agent job off for two weeks, then back. Best way?**

Pause it. In the Claude Managed Agents beta (`managed-agents-2026-04-01`), pausing is the reversible way to stop a scheduled deployment. Python SDK:

```python
client.beta.deployments.pause(deployment.id)
# two weeks later
client.beta.deployments.unpause(deployment.id)
```

Don't use `client.beta.deployments.archive(id)` for this. Archiving is terminal: the schedule stops for good and the deployment can't be modified afterward.

Know what a pause covers. It suppresses scheduled triggers from that moment forward and nothing else, so a session that has already started carries on, and manual runs are still permitted. When you unpause, the deployment resumes at the next scheduled occurrence, and the firings skipped during those two weeks are not backfilled.